**Q: I'm nowhere near my per-second quota, but Zoom returns 429 "Too many concurrent requests" when I delete users in parallel. What's going on?**

That message matches a lock-key limit, which restricts concurrent operations on user resources. According to the rate-limits reference in the Zoom Plugin, a partner-built Claude plugin in Anthropic's knowledge-work-plugins repository, Zoom allows only one concurrent DELETE on the same userId. The reference gives a second case: a POST to `/v2/users` blocks GET, PATCH, PUT and DELETE until it completes. Its example error uses code 429:

```json
{
  "code": 429,
  "message": "Too many concurrent requests. A request to disassociate this user has already been made."
}
```

Check whether two of your parallel requests target the same userId.